The beta header named `interleaved-thinking-2025-05-14` turns on interleaved thinking, meaning thinking between tool calls, for Claude API requests that use manual extended thinking (`thinking: {"type": "enabled", "budget_tokens": N}`). Four models honor it:

- Claude Sonnet 4.6, where the header is deprecated
- Claude Opus 4.5, a model deprecated on Anthropic-operated platforms
- Claude Sonnet 4.5, retired except on Amazon Bedrock (`bedrock-runtime`)
- Claude Haiku 4.5

Adaptive thinking interleaves automatically, and Claude Opus 4.6 interleaves only in adaptive mode.